# The constructor and shape of Claude's desktop toolset class

Through the computer use tool, Claude receives screenshots of a desktop and uses the mouse and keyboard. The Python and TypeScript SDKs represent that tool with a beta class, `BetaAbstractComputerToolset20260801`. A driver is a subclass of it that has one method for each tool, such as `screenshot` or `left_click`.

There are 17 tools, and a driver may cover only some. What the driver implements is on by default. What it leaves out is sent to the API as disabled. A partner's driver is the recommended start. For writing one yourself, the `computer-toolset` directory of the claude-quickstarts repository has a minimal Python and TypeScript example that controls a desktop over VNC. It isn't production code.

The constructor takes three options, passed as they are for the browser toolset class: `configs`, `confirm`, and `tool_configs` (TypeScript: `toolConfigs`). Three browser features have no counterpart here: the URL policy, the file policy, and the state report.

Keyboard access carries a rule that the constructor enforces. A class that implements `type`, `key`, or `hold_key` gets a configuration error unless it receives a `confirm` callable, which approves or refuses each call, or has those tools turned off through `configs`. Overriding `execute` counts as implementing all three.

In TypeScript, an `execute` override types its `name` parameter as `BetaComputerMemberName` and its `input` parameter as `BetaComputerMemberInput`:

```typescript
import type {
  BetaComputerMemberInput,
  BetaComputerMemberName
} from "@anthropic-ai/sdk/resources/beta";
```